**Append Claude's response immediately, or after the tools are answered?**

*I've always appended each response to `messages` as soon as it arrives. With async tools on the Claude Messages API, I'm worried about a crash while I'm sitting on a `wait` call.*

Anthropic's example Python async tool loop delays the append. It stores a response only once each of that response's calls has a result. While the loop holds a wait call, leaving it unanswered until a running call finishes, the response isn't in `messages` yet. An error during the hold can't leave a call unanswered, and the held wait call needs no answer when the loop stops.

If you keep appending immediately, your cleanup has more to do. A stored wait call with no result has to be answered in the same message as the `failed` result, and the recommended answer is `A result arrived.`